Console output is one way to look at the OpenTelemetry spans produced by the Anthropic PHP SDK as it calls the Claude API. Getting there means assembling three objects from the inside out. First comes an exporter, made by calling `create()` on a `ConsoleSpanExporterFactory`. That exporter goes into a `SimpleSpanProcessor`, and the processor goes into a `TracerProvider`. Register that provider ahead of the first call you want traced, and every span is printed.

```php
use OpenTelemetry\SDK\Trace\TracerProvider;
use OpenTelemetry\SDK\Trace\SpanProcessor\SimpleSpanProcessor;
use OpenTelemetry\SDK\Trace\SpanExporter\ConsoleSpanExporterFactory;

$exporter = (new ConsoleSpanExporterFactory())->create();
$tracerProvider = new TracerProvider(new SimpleSpanProcessor($exporter));
```